# Worked example: naming an AWS bucket on Claude Platform on AWS

A developer on Claude Platform on AWS has registered a bucket called `acme-archive` with External Storage, the beta Claude API feature for buckets in an organization's own cloud account.

Her first request refers to the storage by its `estrg_` ID and returns HTTP 400 `invalid_storage_arn`. On Claude Platform on AWS this error has two causes: the ID is neither a bucket ARN nor an `estrg_` ID, or it is an `estrg_` ID that belongs to AWS storage. Hers is the second case. AWS storage there goes by its bucket ARN, the same value that responses return as `id`:

```
arn:<partition>:s3:::<bucket_name>
```

With `acme-archive` as the bucket name, she retries. This time the storage fails verification with HTTP 400 `storage_verification_failed`, and the request changes nothing. The details object, `BetaStorageVerificationFailedErrorDetails`, looks like this, with the message shortened:

```json
{
  "error_code": "storage_verification_failed",
  "failed_checks": [
    { "check": "versioning", "message": "...", "role": null }
  ]
}
```

The `failed_checks` array holds one `BetaExternalStorageFailedCheck` per failed check, and each `message` explains what failed and how to fix it. An optional, nullable `field` string names the request field at fault, and it is sent when the refused request creates or updates a Workspace.

A third code should not be confused with an ID mistake. HTTP 400 `provider_not_allowed` says that the request can't use External Storage on that cloud provider, with the reason given in the error's message.